Marisol runs an online shop for handmade ceramics, and every new listing costs her time. She writes a description of each mug by eye, checks whether two product shots show the same glaze, and counts the pieces in photos of her storage shelves. Her nephew, who built the shop's backend, wants to hand these chores to code.

Claude's vision capabilities, used through the Claude API, fit all three jobs. A developer includes images in a message and asks Claude to analyze them. Claude can describe what is in an image, compare multiple images, count objects, and carry out complex visual analysis tasks. Her nephew places each photo in an image block of the user message, writes the question in a text block beside it, and receives Claude's analysis as text. For the shelf counts he should spell out a counting method, because a simple question might return a wrong number.